Remove Workspace From Service Account treats the default workspace specially when a service account has an explicit membership row there. Calling the Claude API's `DELETE /v1/organizations/service_accounts/{service_account_id}/workspaces/{workspace_id}` deletes that explicit row, but the service account is not fully removed. It reverts to the implicit `workspace_user` membership in the default workspace. A further DELETE against that implicit membership returns 200 and changes nothing.